The Claude Cowork virtual machine (VM) is the isolated environment where Cowork runs shell commands and code when it works on a user's computer. This holds whether Cowork runs on its own or inside the unified Claude experience that brings chat and Cowork together. The endpoint detection and response (EDR) sensor already installed on the computer can't see into this VM. With a beta integration for Team and Enterprise plans on Claude Desktop, IT and security admins can run the sensor inside the VM, so its activity reports to the console the security team already uses.